You don't need to schedule a proxy restart, supply a token or make an API call for a Claude Enterprise MCP tunnel install to get its next server certificate. For installs that use a setup token or your own certificate authority (CA), the new certificate is signed by the install's CA once the remaining lifetime falls to 30 days or less. The mechanism behind this is the daily renewal. Anyone who chose to bring their own server certificate gets no such automation and must renew by hand.